Disabling a member through `configs` on `computer_toolset_20260801` or `browser_toolset_20260801` removes that member from the tools Claude receives in a Messages API request.

```json
{
  "type": "browser_toolset_20260801",
  "configs": {
    "javascript_exec": { "enabled": false }
  }
}
```

Should a call still name the disabled member, your application returns an error `tool_result`. A `configs` that disables every member is rejected; omit the toolset entry from `tools` in that case.